**Server-side compaction: what it does for tool runner users**

Server-side compaction summarizes a conversation inside the Claude API itself, so the client makes no extra request to get the summary. It takes over from client-side compaction, which the tool runner offered in the TypeScript and Ruby SDKs. The upgrade to API version `2026-10-21` removes client-side compaction from the tool runner in both of those SDKs.